# Case Study: A Market-Research Agent Over a Long Session on Claude Opus 5.6

Imagine an agent that searches documents, accumulates many tool results, and streams a final report. After a move from Claude Opus 5.5 to Claude Opus 5.6, its behavior can shift at each stage even when the API returns no error.

**Gathering.** With search or document tools, Claude Opus 5.6 might read more than Claude Opus 5.5, at times more than the task requires. When the extra reading raises costs, a prompt that keeps the research focused is the remedy, applied in new conversations so that earlier turns aren't edited.

**Managing context.** The agent uses two beta features. Context editing can clear old tool results from the conversation. Claude Opus 5.5 is warned beforehand and Claude Opus 5.6 isn't, so the developer confirms that the agent saves needed findings in time. For compaction, Claude Opus 5.6 writes longer summaries than Claude Opus 5.5, and a low `max_tokens` can truncate a summary or leave it missing. The developer leaves room for it.

**Reasoning.** The interface uses `display: "summarized"`. Claude Opus 5.5 streams each thinking summary while it reasons, but Claude Opus 5.6 delivers it once reasoning ends. During the wait the API emits an empty `thinking_delta` event about once a second. The client shows a progress indicator and resets its idle timeout on every event. The rest of the response streams as before.

**Writing.** Reports from Claude Opus 5.6 are more concise than those from Claude Opus 5.5. In rare cases the model is too terse for detailed work such as legal review, and the prompt should then ask for full detail. A related habit appears in agentic coding, where Claude Opus 5.6 might call tools before stating its plan; asking for progress updates addresses that when users need the plan first.